**Briefing for a legal team: `review-proposals`**

**Where it lives.** The skill is part of the Commercial Counsel plugin, `commercial-legal`, published in Anthropic's GitHub repository anthropics/claude-for-legal. The plugin's README says that every output is a draft for attorney review and not a legal conclusion.

**What it does.** An agent in the plugin, playbook-monitor, surfaces proposals to update the team's playbook. With `review-proposals`, an attorney reviews those pending proposals and approves or rejects them. Approved changes are then applied to the practice profile, which the plugin's cold-start interview writes when it learns how the team works.

**How it starts.** The skill's examples show two routes. A user can invoke it directly:

```
/commercial-legal:review-proposals
```

It is also shown running automatically after playbook-monitor notifies the user. The command takes no arguments because the pending proposals file supplies what it works on.

**What happens first.** Claude's opening instruction is to load the playbook-monitor agent and run the review and approval flow, which is Step 5 of that agent.

**What happens when nothing is waiting.** Two conditions end the run early: there is no proposals file, or the file exists but is empty. In either case the skill gives Claude a fixed response, "No pending proposals. Playbook is up to date.", and tells it not to proceed further.